A security training platform runs lab conversations on Claude Opus 5.6 with Claude Opus 5.5 as the backup. One request comes back declined, with no error and no sign that the backup was tried.

The platform uses message threads on the Claude API (beta, header `message-threads-2026-08-12`), in which the server rebuilds the stored conversation before calling a model. With server-side fallback, if the API can't rebuild the conversation for a model in `fallbacks`, it skips that model and returns no error. It might skip Claude Opus 5.5 on a Claude Opus 5.6 thread, or Claude Sonnet 5.5 on a Claude Sonnet 5.6 thread.

When the requested model refuses and no fallback model remains, the caller receives that refusal, with `stop_reason: "refusal"`. To make falling back to the skipped model possible, send the full conversation in a request without `thread`.